At an online grocery, the finance lead notices that two teams calculate revenue differently and wants the numbers defined once, along with the ways to slice them. In a Rill project, that kind of definition is a metrics view, and the Rill plugin in the Claude marketplace has a skill for it. The rill-metrics-view skill covers semantic-layer metrics views with dimensions, measures and security policies. Measures are figures such as revenue or customer count, and dimensions are the attributes those figures are broken down by. The skill is one of eight in the plugin and loads automatically during work on Rill project files. She can also invoke it with a prompt like the listing's own example: "Create a metrics view for my orders table with revenue and customer count measures".